**Answer every tool call, and put results first**

After Claude asks for tools through `tool_use` blocks in a Claude API response, the next user message must meet two requirements. Each call needs its own `tool_result` block, and those blocks must come ahead of any text in the message. For example, a response with three calls needs three results at the start of the reply. Leaving an ID unanswered, or opening the message with text, produces an error containing `tool_use ids were found without tool_result blocks immediately after`.